# Decision guide: what an LLM gateway should return when a provider rejects thinking blocks

**Applies to:** Claude Desktop on 3P, behind an LLM gateway, on models with preserved thinking. On these models the provider can reject a request whose earlier thinking blocks no longer match the content before them. The gateway then decides what the session receives.

**Recommended choice:** pass along the provider's status code and error body untouched. The session removes the earlier thinking blocks, retries, and shows the user just the reply.

If the gateway alters the rejection, the result in Claude Desktop 18.19841.1 or later depends on the alteration:

| What the gateway returns | What the session does | What the user sees |
|---|---|---|
| `422` with the provider's message kept | Removes the earlier thinking blocks and retries | Only the reply |
| `400` or `422` holding only the gateway's own text | Can send the request two more times | Only the reply, if one of those requests succeeds |
| Another status, such as `403` or `500` | Does not recover | The error, repeated on each later message in the conversation |
| An error inside a response stream that began with `200` | Does not recover | The error, repeated on each later message in the conversation |

The second row is not a safe design target. The two extra requests are not sent in every case, so a gateway that substitutes its own wording leaves some rejections without that recovery.

None of the table applies to Claude Desktop versions before 18.19841.1. There, any change to the rejection's status code, or any replacement of its message, makes each later message in the conversation fail. That includes the `422` in the first row.